**Five mistaken assumptions about Claude API errors, corrected**

*"In Go, any failed call can be read through `apierr`."* After `client.Messages.New(ctx, params)`, a non-nil `err` may come from the transport layer, for instance a `*url.Error` around a `*net.OpError`. With `var apierr *anthropic.Error` declared, `errors.As(err, &apierr)` returns false for such errors, and an `else` branch has to deal with them.

*"A Go `default` case has nothing useful to report."* When a `switch apierr.StatusCode` has no case for a response, the unwrapped `*anthropic.Error` still holds the HTTP status in `apierr.StatusCode` and the request ID in `apierr.RequestID`.

*"The `.type` property is a Python feature."* The error type is the API's string name for a failure category. The TypeScript, Ruby and PHP SDKs expose it as `.type` on the caught error, exactly as Python does.

*"A `permission_error` is a 401."* Its status is 403, meaning the action is not allowed for the credential in use. Status 401 goes with `"authentication_error"`, which indicates an invalid or missing API key.

*"Separating rate limits from overload in Python takes status numbers or message matching."* Catching `anthropic.APIStatusError`, the base class for non-2xx responses, and comparing `e.type` does the job:

```python
try:
    msg = client.messages.create(...)
except anthropic.APIStatusError as e:
    if e.type == "rate_limit_error":
        ...  # rate limiting
    elif e.type == "overloaded_error":
        ...  # overload
    else:
        raise
```

The final `raise` passes along every other type, such as `"permission_error"`, so that it is not swallowed. String matching on error messages should be avoided in every SDK in favor of the typed exception classes.